Every morning a lawn-care scheduler runs a job that must look up conditions for each client's town before assigning mowing routes. A chatty reply in place of a lookup breaks the job. The scheduler runs on Claude Haiku 5.5 (`claude-haiku-5-5`), a model that accepts forced tool calls, so the Claude Messages API can make the call mandatory. With a `get_weather` tool defined in the request's `tools` parameter, this value forces a call to it:

```json
{
  "tool_choice": { "type": "tool", "name": "get_weather" }
}
```

The type `tool` selects one specific tool, and `name` identifies which. The setting doesn't carry over to every model. Claude Fable 5.2 and 5.1, Claude Mythos 5.2 and 5.1, Claude Opus 5.6 and 5.5, and Claude Sonnet 5.6 and 5.5 answer it with a 400 error. It also can't be combined with manual extended thinking (`thinking: {"type": "enabled"}`) on any model.